**What plugin update, prepaid, owner transfer and project activities have in common**

Code that processes Claude Compliance API results from `GET /v1/compliance/activities` can read the same base fields on several kinds of record: plugin updates, prepaid auto-recharge, usage credit auto-reload, primary owner transfers and Claude project events. The organization fields, which can be missing or null, are `organization_id` and `organization_uuid`. Three more optional fields are `type`, `id` and `created_at`. Each record also has an `actor` field, whose value takes one of 12 forms, including `APIActor`, `UserActor` and `UnauthenticatedUserActor`.